The session lifecycle counters and the `post-session` hook can disagree on a Claude Code self-hosted runner. Four endings count as `completed` in the counters: the runner releasing the session to free its slot, a timeout at startup, the server moving the session elsewhere, and an archive or delete that the runner's poll spotted before the process exited. The hook groups those with cases such as a draining runner or a session exceeding `--kill-session-after-min`, and reports them all in `CLAUDE_RUNNER_EXIT_REASON` as `interrupted`. Self-hosted environments are in public beta on Team and Enterprise plans.